**I signed in to Claude Code with my regular Claude account on a couple of machines. Is there somewhere I can see those logins?**

Check Settings > Account. When you use your Claude account to authenticate into Claude Code, those sign-ins are listed there alongside your other sessions, and you can log out of them from the same place. That lets you end Claude Code access without logging out of all active sessions, which would also sign out your browsers, mobile devices and desktop applications. Should the Claude Code sign-ins not appear in Settings > Account, manage your authorization tokens in Settings > Claude Code.